In the C# SDK, `client.Beta.Organization.Users.List(new() { Limit = 10 })` lists an Anthropic organization's members through the Claude Admin API, which handles organization management. The `Limit` property goes in an object initializer. Calling `Paginate()` on the returned page and consuming it with `await foreach` auto-pages: the SDK fetches later pages while the loop runs. With `page` holding the result of the list call, the loop is:

```csharp
await foreach (var u in page.Paginate())
{
    // ...
}
```